**Decision Guide: How Much of the Business Pulse to Produce**

Owners using the business-pulse skill in Anthropic's small-business plugin do not always want the whole one-page snapshot. The skill tells Claude to read the wording of the request and size the pulse to fit.

**Is the request general?** A casual "how are we doing" gets a fuller report. Claude follows the exact template in `reference/output_template.md`, keeps only sections backed by real data, and omits headers for connectors that were not available.

**Is it about money only?** "Just cash" or "financial check" limits the output to Cash & Finance plus risks related to accounts receivable (AR). Among the risks the skill scans for are ledger invoices more than 30 days past due, each listed with customer, amount and days overdue.

**Is it about deals only?** "Pipeline only" or "deals check" yields the Pipeline section and stalled-deal risks. The skill's HubSpot scan looks for deals with no activity in 7 or more days and for open deals whose close date is already in the past.

**Is it about what is pressing?** "Watch list" or "anything urgent" returns the Watch List and all risks, with the metric sections left out.

**Is time short?** "Quick snapshot before a call" is the tightest cut, consisting of the TL;DR and the #1 Priority with no full sections.

**What should be offered next?** Claude ends with one line on what the pulse covered, then the most relevant next step and at most two others:

- Cash or AR flagged red points to `invoice-chase`, run by saying "who owes me money".
- A session dominated by growth questions points to `growth-pulse`, run by saying "is my marketing working".
- A wish for a weekly pulse points to `/monday-brief`, run by saying "Monday brief".

Three offers is the maximum, and one the owner declined this session is not repeated.